`--system-prompt` and `--append-system-prompt` are Claude Code flags that each have a text form and a `-file` form. Version 2.1.283 changed both flags to accept the two forms together. When a file and text are both supplied, the file's text comes first.

```
--system-prompt
--append-system-prompt
```